The Zoom plugin's guide "Retrieve Meeting Details and Subscribe to Events" states that most Zoom event subscriptions are account-level rather than meeting-specific. Webhooks and WebSockets both have account scope, so the handler that receives the events must filter them by meeting ID. The Reports API has account scope as well, but there the guide says to query by meeting ID. The guide belongs to a partner-built plugin for Claude.